**Claude for Outlook messages that succeed without a model menu**

Messages in Claude for Outlook sometimes go through although no model menu is shown. On Foundry direct or a gateway using `gateway_api_format: anthropic`, the menu is missing when none of the offered IDs is one that Outlook accepts. Outlook then usually requests one specific ID. A gateway or Microsoft Foundry resource that serves Claude Opus 4.7 under it answers normally, and one that refuses it causes an error that varies with the HTTP status. That ID is `claude-opus-4-7`.